**The agent went quiet after finishing its draft. How do I know grading is still alive?**

I'm running an outcome in Claude Managed Agents and want some sign of activity. Seeing what the reviewer is thinking would be a bonus.

**Answer:** Watch for `span.outcome_evaluation_ongoing`. In Managed Agents (beta), it is a heartbeat emitted while the grader, the component that evaluates the artifact against your rubric, is running:

```json
{
  "type": "span.outcome_evaluation_ongoing",
  "id": "sevt_01ghi...",
  "outcome_id": "outc_01a...",
  "iteration": 0,
  "processed_at": "2026-03-25T14:02:10Z"
}
```

The bonus isn't on offer. The grader's internal reasoning is opaque, and this event tells you only that it is working. Its written feedback comes later, in the `explanation` field of `span.outcome_evaluation_end`.